**Unanswerable diligence items in the cease-desist skill**

The ip-legal cease-desist skill in Anthropic's claude-for-legal repository has a rule for critical counterparty diligence items that cannot be answered, for example when the entity can't be confirmed, or its size is unknown and it is on no public register. Claude is told to say so and flag: "I can't confirm [entity / size / counsel] from available sources. Do you have this, or should we pause until a paralegal or OC runs the confirmation?" OC here means outside counsel.